Priya, a backend developer at a logistics firm, was told by her platform team that their proxy in front of the model, an LLM gateway, forwards to Claude Platform on AWS. Because the team named that provider specifically, she should set Claude Code's provider-specific block in place of `ANTHROPIC_BASE_URL`. Without such an instruction, this block is the wrong choice. In Bash or Zsh, with her own gateway URL and workspace ID:

```bash
export ANTHROPIC_AWS_BASE_URL=https://llm-gateway.example.com/anthropic-aws
export ANTHROPIC_AWS_WORKSPACE_ID=wrkspc_01ABCDEFGHIJKLMN
export CLAUDE_CODE_SKIP_ANTHROPIC_AWS_AUTH=1
export CLAUDE_CODE_USE_ANTHROPIC_AWS=1
```

A Windows colleague sets the same four variables in PowerShell, each in the form `$env:CLAUDE_CODE_USE_ANTHROPIC_AWS = "1"`. The skip-auth variable tells Claude Code not to sign requests with cloud credentials, since the gateway holds those. If the gateway needs its own bearer token, she adds `ANTHROPIC_AUTH_TOKEN` and keeps the skip-auth variable set.